An accountant working from a hotel room wants her pocket gadget to link up with the assistant app on her laptop. The gadget failed to join any wireless network at startup, and she assumes that rules it out.

The failed connection does not matter. The m5-onboard skill, in the cwc-makers plugin of Anthropic's claude-plugins-official repository, explains that the Cardputer's Claude Buddy app talks to Claude Desktop over BLE (Bluetooth Low Energy). That link to Claude.app is local, so it works regardless of the device's WiFi state. The first time only, she opens Claude Desktop and chooses **Help → Troubleshooting → Enable Developer Tools**; this one-time setting persists across launches. She then picks **Developer menu → Hardware Buddy → Connect**. On later days she can skip the first step and go straight to the Developer menu.